**`run_linter` was allowed, so who lints the file?**

Take an agent with a custom tool named `run_linter` in the Claude Managed Agents beta (`managed-agents-2026-04-01`). Its call pauses for approval, and a reviewer answers with a `user.tool_confirmation` whose `result` is `allow`. No file has been linted at that point, since running a custom tool remains the client's job after approval. The raw HTTP client invokes the linter on the requested `file_path`, collects the output, and sends it to the session. The event that carries this output after an allowed `agent.custom_tool_use` is `user.custom_tool_result`.